Connecting to an MCP server through a gateway has a dedicated pair of types in the beta Claude Managed Agents API for Amazon Bedrock. One type describes the connection when a client specifies it, and the other describes it when the API returns it. The specifying type is `BetaManagedAgentsAWSAgentCoreGatewayMCPServerParams`, and the returned type drops the `Params` suffix to become `BetaManagedAgentsAWSAgentCoreGatewayMCPServer`.